**Q: We just hired five people halfway through our Claude Enterprise contract. Do they have to wait until renewal, and if not, will we pay for a whole year?**

They don't have to wait, and you won't pay for the full year. Seats can be added to a Claude Enterprise plan at any time during the annual term. The cost of the new seats is prorated, meaning you pay only for what remains of the current billing cycle.

The charge is immediate, so expect it at purchase and not at renewal. The purchase flow in Organization settings > Organization and access shows the prorated amount for review before an Owner or Primary Owner confirms.